**A `model` override either sets the pin or clears it**

A `model` override, passed when a Claude Managed Agents session is created, takes the place of the agent's entire `model` object for that session. Nothing is merged, which decides what happens to `inference_geo`, the pin on the geography serving model requests. If the override contains the key, its value is applied to the session:

```json
{"id": "claude-opus-5-6", "inference_geo": "us"}
```

If the override leaves the key out, as `{"id": "claude-opus-5-6"}` does, the agent's pin is cleared for that session.